A science department head gives a few words from an OpenSciEd lesson title, and several lessons match. He does not want tiers built on the wrong one.

The `k12-lesson-differentiation` skill from anthropics/k12-teacher-skills tells Claude to confirm first. When the Learning Commons Knowledge Graph tool `find_curriculum_lessons` returns multiple candidates, Claude echoes each `fullOrdinalName` and `lessonName` back to the teacher before fetching any materials. Once the teacher confirms, Claude calls:

```
find_materials_for_lesson(lessonIdentifier)
```

From the result it extracts six things:

1. The anchoring phenomenon.
2. The unit driving question.
3. The lesson's investigative phenomenon or question.
4. The lesson's position in the unit storyline.
5. The foregrounded SEPs (science and engineering practices) and CCCs (crosscutting concepts).
6. Any routines or activity structures used.